**Q: Am I right that the clinical-trial-protocol skill doesn't plan formal tests comparing adverse event rates between arms?**

Yes. Section 9.4.4 (Safety Analyses) in Anthropic's clinical-trial-protocol skill (anthropics/life-sciences) makes the comparison between arms descriptive only, with no formal statistical testing, though a risk difference may be calculated if clinically relevant.

All adverse events (AEs) are coded with MedDRA by System Organ Class and Preferred Term. Summary tables give the number and percentage of participants with any AE, treatment-related AEs (a Possible, Probable or Definite relationship), Grade 3–4 AEs by CTCAE grading, serious AEs, AEs leading to dose reduction, AEs leading to treatment discontinuation, and fatal (Grade 5) AEs. The denominator is the safety population, meaning participants with at least one dose.